A platform engineer turns on usage reporting for his coding assistant, runs a test command, and the terminal sits there without finishing. The test was the quick verification from the Claude Code ROI guide in the `anthropics/claude-code-monitoring-guide` repository:

```bash
export CLAUDE_CODE_ENABLE_TELEMETRY=1
export OTEL_METRICS_EXPORTER=console
export OTEL_METRIC_EXPORT_INTERVAL=1000
claude -p "hello world"
```

The same guide anticipates the problem. It notes that telemetry, the metrics Claude Code emits about cost and usage, may require a clean Claude Code installation if hanging occurs. So a clean installation is the remedy to try, though the guide says it may be required, not that it always is. For common issues, the guide points to two places: the repository's `troubleshooting.md` file and the official Claude Code troubleshooting docs at https://docs.anthropic.com/en/docs/claude-code/troubleshooting.